Once in a while, a podcast hosting service's chapter generator crashes with a JSON parse error. It sends transcripts to Claude with a schema in `output_config.format`, and the developer assumed a schema meant every response could go straight to the parser.

Structured outputs on the Claude API make the response follow the schema, but a response can still end early. Two causes are a refusal, where Claude declines the request, and the token limit, which the request sets with `max_tokens`. A three-hour episode with dozens of chapters could reach a low limit partway through the JSON.

The fix is an ordering change: read the response's stop reason, which says why generation ended, and parse only after that check. Responses that ended early go down a separate path in the service's code. When the request is streamed, the stop reason to check arrives in the `message_delta` event.